A support-team analyst at a travel agency is wiring up search over help articles. She wonders whether the articles and a customer's question should be turned into vectors in exactly the same way.

In the Claude Cookbooks Voyage AI retrieval example, both go through `voyage-2`, but with different `input_type` values:

```python
import voyageai

vo = voyageai.Client()

doc_embds = vo.embed(
    documents, model="voyage-2", input_type="document"
).embeddings

query_embd = vo.embed(
    [query], model="voyage-2", input_type="query"
).embeddings[0]
```

Here `documents` is a list of strings and `query` is one string. The corpus uses `"document"` and the search question uses `"query"`. With either value, Voyage prepends a special prompt to the text before embedding it, and the guide recommends setting the argument for retrieval to enhance quality. Because `embed()` takes a list, the query is wrapped as `[query]`, and `[0]` pulls out its single vector.